# How to Manage a User Account with the Zoom Users API

These steps use the endpoints listed in the Users API reference of the Zoom plugin, a partner-built plugin in Anthropic's knowledge-work-plugins repository. The name in parentheses after each call is its operation ID, the identifier that the reference lists for that operation.

**1. Confirm scopes first.** The reference notes that Zoom defines scope names per operation, often with granular names. Look up the exact scopes for each call below on its Zoom API Hub operation page before writing code.

**2. Create or find the user.** POST `/users` creates users (`userCreate`), and GET `/users` lists them (`users`). A single user is fetched with GET `/users/{userId}` (`user`).

**3. Make general changes with PATCH.** PATCH `/users/{userId}` updates the user (`userUpdate`). Settings have their own path: read them with GET `/users/{userId}/settings` (`userSettings`) and change them with PATCH on the same path (`userSettingsUpdate`). GET `/users/{userId}/permissions` returns the user's permissions (`userPermission`).

**4. Switch to PUT for four specific updates.** Email, password, status and presence status are each changed with PUT rather than PATCH:

```
PUT /users/{userId}/email            userEmailUpdate
PUT /users/{userId}/password         userPassword
PUT /users/{userId}/status           userStatus
PUT /users/{userId}/presence_status  updatePresenceStatus
```

The current presence status can be read with GET `/users/{userId}/presence_status` (`getUserPresenceStatus`).

**5. Handle the profile picture.** POST `/users/{userId}/picture` uploads one (`userPicture`), and DELETE on that path removes it (`userPictureDelete`).

**6. Remove the account when needed.** DELETE `/users/{userId}` deletes the user (`userDelete`).